**Estimated-cost view on the Claude Desktop Usage page**

The estimated-cost view was added to the Usage page chart for third-party (3P) deployments in Claude Desktop v1.40609.0 (2026-08-27). It was available when the organization had turned on cost estimates. The chart could then switch between tokens and estimated cost per day, or per week at 90 days. Days containing turns with no estimate appeared as gaps rather than as $0.